Cross-language support for Swift and C-based languages, along with compatibility with Swift Package Manager projects, is available in Claude Code through a plugin that brings in SourceKit-LSP, the Swift language server from Apple. A developer looking for these two capabilities in the Claude plugin marketplace will find them described under Swift LSP.